**My manager wants to know how long we can count on Claude Mythos 5.1. When did it launch, and when does it go away?**

Anthropic released Claude Mythos 5.1 on September 1, 2026, and its retirement will be no sooner than September 1, 2027, one year after launch. Read that second date as the earliest possible retirement, since it isn't a fixed shutdown day. The model's status is Active (verification required), which reflects that it is in service but open only to organizations verified through Anthropic's verification programs. For longer-range planning, note that Claude Mythos 5.2 is the current Mythos model.